# Two Reasons a File's Content Is Out of Reach in the Claude Files API

In the Claude Files API, a file's content and its metadata sit at different addresses. Download File fetches the content, and Get File Metadata fetches the metadata:

```
GET /v1/files/{file_id}/content
GET /v1/files/{file_id}
```

Two documented errors concern content that cannot be obtained. They differ in status, cause and the field involved.

| | `file_not_downloadable` | `file_expired` |
|---|---|---|
| HTTP status | 400 | 404 |
| Field involved | `downloadable: false` | `expires_at` has passed |
| Meaning | The file cannot be downloaded | The content is no longer available |
| `details` type | `FileNotDownloadableErrorDetails` | `FileExpiredErrorDetails` |

The first error is tied to where the file came from. Downloading is limited to files that a tool generated, the code execution tool being one example. A file marked `downloadable: false` produces status 400 with `error_code: "file_not_downloadable"`.

Time is the cause of the second error. Once the moment recorded in a file's `expires_at` is in the past, its content is no longer available, and the API returns status 404 with `error_code: "file_expired"`.

Both errors follow the pattern used across the Files API, in which a `details` object carries the `error_code` value. The third documented error, `storage_quota_exceeded`, does the same through `StorageQuotaExceededErrorDetails`, though it concerns exhausted storage and not a particular file's content.